**Q: What are the rules for colors and figure captions in S&P Global's earnings-preview-beta report?**

The report template handles color with four CSS classes. Positive values use `class="pos"`, green (#0d7a3e); negative values use `class="neg"`, red (#c0392b); neutral or flat values use `class="neutral"`, gray (#555). The row for the subject company, the one being previewed, uses `class="highlight-row"` for a light blue background.

Figures are numbered in sequence as "Figure 1:", "Figure 2:" and so on, and every chart and table carries the attribution "Source: S&P Capital IQ" beneath it. Figures 1-8 sit on pages 3-5 of the earnings-preview-beta report. The Consensus Estimates table on page 2 is the exception to numbering and has no figure number.